**Ghostscript in Cowork**

Ghostscript was removed from Cowork in Claude Desktop v6.6395.0 (2026-11-17). As a result, Claude can no longer convert or render `.eps` and `.ps` files there. Three commands went with it: `gs`, `ps2pdf` and `pdf2ps`. A job that relied on them, such as shrinking a PDF, can't be run with those commands in Cowork.